# Postmortem: an MCP tunnel outage caused by freeing a certificate slot

**Summary.** While setting up a new install of our Claude Enterprise MCP tunnel, setup logged `maximum of 2 non-archived certificates`. An Owner revoked one of the two CAs without asking who used it. A running install depended on that CA, and its requests began failing at that moment.

**Why it happened.** A tunnel holds two CAs at most, so making room was the right goal. Revocation has no delay, however: an install that still uses the revoked CA fails until an Owner adds the CA again or it is replaced. We recovered when the Owner added it back.

**Correct procedure for this error.**

1. Together with an Owner, revoke a certificate that no install uses.
2. Continue the setup. If the failed install was removed, add the cluster or host again; otherwise run setup again.
3. Test the tunnel with a tool call to confirm the fix.

**Related revocations we reviewed.** Two tunnel client errors lead to the same kind of decision.

- `HTTP 401 Unauthorized`: check the token's status on the tunnel's page in claude.ai, then replace the connect token. If someone stored a setup token or another kind of key by mistake, that credential stays valid. It should be revoked, but only after a check for other uses, since revoking it cuts off whatever else relies on it.
- `invalid credential` caused by another tunnel's connect token: replace the token. The old one appears on the other tunnel's page, and it is revoked only if no install of that tunnel uses it.